**I'm tired of re-explaining my design preferences to Claude for every new page. Can I save them somehow?**

**Answer:** Create a Skill for that. A Skill can package your visual references, successful examples and specific design preferences, so Claude applies your established design standards without you explaining them again each time. You don't have to assemble it alone. Ask Claude to help you create a content design skill, which bundles your formatting preferences, aesthetic direction and quality standards into a reusable workflow. For example:

```
Help me create a content design skill that bundles my formatting preferences,
aesthetic direction, and quality standards into a reusable workflow.
```

This is the approach to take when you want consistent design standards across your outputs.